# Troubleshooting a hand-written Claude Code mod

These entries cover `first-mod`, a sample mod for Claude Code v2.1.287 or later that counts tool calls in a variable named `calls` and adds a `/tally` command to print the count. A mod is a plugin with a hooks module, here `hooks/register.js`, which registers event handlers called hooks.

**`/tally` is missing from the command list.** This means the hooks module didn't load. Check how the session was started: `--plugin-dir` loads a plugin directory for a single session and doesn't install it, so each session that needs the mod takes the flag.

```bash
claude --plugin-dir ./first-mod
```

Confirm too that the module exports `register`. Claude Code calls that function when the mod loads and passes it `on`, and each hook comes from a call to `on` that names an event.

**I want to test the command without opening a session.** Use non-interactive mode:

```bash
claude -p "/tally" --plugin-dir ./first-mod
```

A working mod prints `first-mod: Claude has made 0 tool calls since this mod loaded`.

**The count fell to zero after I saved an edit.** That is expected. During an interactive `--plugin-dir` session, Claude Code hot-reloads the hooks module when its code changes, and a transcript line reports that the mod reloaded and lists its hooks. Every reload runs `register` again, so `calls` returns to `0` and `/tally` counts from the beginning.

**My `session.start` hook ran more than once in a session.** The event fires at the start of the session, before the first prompt, and then again on each reload of the mod. Have the hook return `next(e)` so the session starts in the usual way.